**Code review: the defensive half of `rerank_results`**

The Python function under review comes from the Claude Cookbook guide to retrieval augmented generation (RAG), dated July 2, 2024. It asks `claude-haiku-5-5` to pick the `k` best documents from the vector search `results`. By this point the model's comma-separated index numbers are in `indices_str`, and the code sits inside a `try` block.

```python
    relevant_indices = []
    for idx in indices_str.split(","):
        try:
            relevant_indices.append(int(idx.strip()))
        except ValueError:
            continue
    if len(relevant_indices) == 0:
        relevant_indices = list(range(min(k, len(results))))
    relevant_indices = [idx for idx in relevant_indices if idx < len(results)]
    reranked_results = [results[idx] for idx in relevant_indices[:k]]
    for i, result in enumerate(reranked_results):
        result["relevance_score"] = 100 - i
    return reranked_results
except Exception as e:
    print(f"An error occurred during reranking: {str(e)}")
    return results[:k]
```

**Validation.** Three checks are applied to the model's output. An item that `int()` cannot convert raises `ValueError` and is skipped. An index that is not below `len(results)` is filtered out. The slice `[:k]` caps the list, so extra indices are ignored.

**Fallbacks.** Two exist. When no index parses at all, the function takes the top `k` in their original order. When any exception is raised, it prints the error and hands back `results[:k]` without reranking.

**Scoring.** The first document gets a `relevance_score` of 100, the second 99, and so on down by 1 per rank. The number records position in the list and is computed by the code, not supplied by Claude.

**Reviewer's remark.** The exception path returns before the scoring loop, so this function adds no `relevance_score` to results returned that way.